**Q: I'm curious about the plumbing. What systems do ABC Legal's agents connect to, and what kicks off the recurring ones?**

ABC Legal's Claude Managed Agents reach other systems through MCP wiring and credential vaults. They connect to ABC Legal's own platform, which has over 100 tools available, to Metabase for reporting, to Slack for human-in-the-loop interaction, and to Atlassian for project management. Recurring agents run on cron schedules through Bitbucket Pipelines, which already handles repo access, secrets and billing. Anthropic's August 17, 2026 customer story lists both the MCP connections and the scheduled deployments among the capabilities that proved especially important at scale.